The Results table in the `ai-tool-handoff` skill's summary template (corporate-legal plugin, Anthropic's claude-for-legal repository) has one row per clause type and three counts: documents flagged by Luminance or Kira, the number left after the judgment layer, and the number that are material. The judgment layer is the step that asks whether a flagged clause applies to the deal. For change of control, the second count means clauses actually triggered by the deal structure and the third means those above the materiality threshold.

```markdown
| Clause type | Docs flagged | After judgment layer | Material |
|---|---|---|---|
| Change of control | [N] | [N actually triggered by deal structure] | [N above threshold] |
| Assignment | [N] | [N] | [N] |
```